Code execution, a Claude Platform tool, has three main uses: analyzing data, generating files, and iterating on solutions. It supports this work by running Python and Bash code in a sandboxed container. A developer working with the Claude API can therefore pick the code execution tool when a task calls for analysis of a dataset, when the desired output is a file, or when a solution needs repeated refinement.